**A route alone is not enough under the chart's egress policy**

Teams that deploy a Claude Enterprise MCP tunnel with the Helm chart and have its egress policy on must record a new server in one more place. Look at the current list before editing it. An empty list means that a default rule still allows every pod in the release's namespace, and that rule ends as soon as one entry appears, so your existing servers have to go in as well. The list is the top-level value `networkPolicy.egress.mcpServers`.